# How to schedule an effort increase and a new tool in a compacting Claude API agent

Some agents begin at low effort (the setting that trades cost for intelligence) and later need the default effort and one more tool. In Anthropic's August 24, 2026 test of an issue-triage agent on Claude Sonnet 5 with the 5-minute prompt cache, both edits broke the cache, so their timing set their price.

1. **Hold the edits while the context is growing.** Applied at requests 12 and 17, the effort switch forced 39,000 cached tokens to be written again and the added tool forced 60,000. Those re-writes came to $0.23 USD per session.
2. **Wait for compaction**, the step that condenses the conversation into a summary once the prompt passes a token trigger (80,000 tokens in this test).
3. **Send both edits on the first request after it.** That timing was $0.20 USD per session cheaper than the mid-session timing, with a 95% confidence interval of $0.11 to $0.29 USD.
4. **Expect to break even on caching.** Re-write costs at this point landed within $0.01 USD of never changing anything. The sessions did total less than unchanged ones ($0.75 against $0.81 USD), but that came from the early low-effort requests and from second compactions in two unchanged sessions.

**Warning for newer models.** On November 9, 2026, Anthropic tested Claude Opus 5.5 and Claude Fable 5.2 on the Claude API with adaptive thinking and `prefix_mismatch_behavior` set to `"error"`. When the compaction reply held a thinking block and was sent back, adding a tool to `tools` on the next request returned a 400 error.